**I found an "Instructions" box in the Claude for Word settings and I'm staring at it blankly. What do people put in there?**

Put in preferences that you want applied to every conversation in Word. Three kinds work well in the Instructions field of Claude for Word. The first is tone and style conventions, such as "use formal tone" or "follow APA citation style". The second is document structure preferences. The third is recurring context about your workflow, the background you'd otherwise explain again in each chat.

The field is under Settings in the add-in sidebar. Its contents affect Word only and are separate from Instructions set in Excel or PowerPoint. The add-in is offered on Pro, Max, Team, and Enterprise plans.